`.parse()` on the messages resource, written `client.messages.parse()`, is the recommended way to use structured outputs with the Claude SDKs. Structured outputs hold Claude's response to a JSON schema, and this method automatically validates the response against that schema for you. The alternative is a direct `messages.create()` call, which takes:

```
output_config: {format: {...}}
```

Some SDK methods, `.parse()` among them, also accept a convenience parameter named `output_format`. That name is an SDK convenience, and `output_config.format` remains the canonical API-level parameter.